**Q: My MCP tool call can run for a long time. Is there a built-in way for the server to tell the client how far along it is?**

Yes. The Model Context Protocol (MCP), in specification version 2026-07-28, includes progress tracking meant for long-running operations. It works through notification messages: while a request that the client issued is being handled, the server may send progress notifications that report its status. These messages use the method `notifications/progress`.

Keep in mind that the feature is optional. The specification says the server MAY send these notifications, so a compliant server can also stay silent until it returns the final response. To receive updates at all, the client asks for them by attaching a `progressToken` to the request's `_meta` metadata.